Small charities use a grant-finding assistant to discover open funding calls. It runs on Claude Opus 4.8 at `medium` effort with web search tools attached, and it frequently replies without searching, although funding deadlines change all the time.

The effort parameter, which trades token spend for intelligence, also affects tool use. Increasing it raises tool usage on Claude Opus 4.8, especially in knowledge work like this, and `high` or `xhigh` show substantially more tool usage in agentic search and coding. Moving the assistant to `high` or `xhigh` is one fix.

The prompt is the other. When Claude Opus 4.8 is not using web search tools, the developer can clearly describe why and how it should:

```text
Funding calls open and close often, so search the web for each funder's current deadlines before listing any grant.
```